**What does Nate Schmidt mean by "local" versus "global" reasoning?**

Schmidt, an engineer at Cursor, used the terms to explain his moon-landing test, in which Claude Opus and Claude Fable 5 were each prompted to build a rocket in a space-flight simulator and land it on the moon. "With Opus, it was doing local reasoning—thinking about what just happened and what's immediately about to happen," he said in Anthropic's July 2026 customer story. "With Fable it's global reasoning. It's thinking about the entire mission." Claude Opus got no result in twelve-plus hours, while Claude Fable 5 landed in a couple of hours.